**Cross-account replay of Claude Fable 5.2 conversations**

Cross-account replay means sending a stored conversation to the Claude API through a different account from the one that created it. For Claude Fable 5.2, the API drops thinking blocks that another account produced, so the replayed conversation loses the reasoning they held. Send each stored conversation through the account that produced it, or through an account linked to that one.